Readers who want more information about a Claude marketplace plugin that recommends outside counsel are pointed to two sites, topcounsel.ai and lsuite.co. Both addresses are given together at the end of the plugin's description. The listing that supplies them is the one for TopCounsel by The L Suite, which offers outside counsel recommendations from in-house counsel.